The Blender connector for Claude was built by the Blender developers. It was released as part of Claude for Creative Work. The connector gives Claude access to an open Blender scene through Blender's Python API, and it is set up by adding it in Claude Desktop and installing an add-on inside Blender.